**My team lead handed me an `sk-ant-api03-` key for a Compliance API script. Every call says `Not found`. Is the API down?**

The key type is the problem. The `sk-ant-api03-` prefix marks a Developer API key, which the Compliance API doesn't accept. Most endpoints treat it exactly as if you had sent no key, answering 404 with type `not_found_error` and only the words `Not found`.

Two endpoints behave differently and return 401 `authentication_error`: organization settings (`GET /v1/compliance/organizations/{organization_id}/settings`) and Security posture (`GET /v1/compliance/organizations/{organization_id}/security_posture`).

Ask your lead for a Compliance Access Key (`sk-ant-api01-...`) or a Console Admin API key (`sk-ant-admin01-...`).